`distill-session` is one of the skills in the XMemo plugin for Claude, a plugin that gives Claude a user-owned memory shared with other AI tools. The skill takes an important Claude conversation or work session and turns it into concise, retrieval-ready XMemo outcomes. Listed uses include summarizing key points, preserving decisions and rationale, and extracting TODOs.